To look up how a particular service account belongs to a particular workspace in the Claude API, send a GET request to `/v1/organizations/workspaces/{workspace_id}/service_accounts/{service_account_id}`. The caller must hold an OAuth access token with the `org:admin` scope; an Admin API key will not work for this lookup. This operation, which returns the service account's membership in that one workspace, is named Get Service Account Workspace Member.